**I assume that if I skip a question in legal-builder-hub's setup, I'll be reminded before it saves anything. Correct?**

Correct, that is what the instructions call for. The cold-start-interview skill of the `legal-builder-hub` plugin tells Claude to let you skip, flag the skip in your profile and keep track of it. Before writing the profile and recommending a starter pack of community skills, Claude is to list every skipped or placeholder answer and ask: "Want to fill any of these now, or leave them as placeholders? Your starter-pack recommendation is only as good as the profile." It then waits for your reply. The profile is never to be written with silent gaps, so each placeholder should be a deliberate skip you confirmed. You can fill one in later with `--redo`.